**I copied Anthropic's PHP example for Claude's memory tool and it runs nicely. Safe to ship as is? My colleague did the same in Ruby.**

Not yet. The PHP, Ruby and Go examples all rely on an in-memory store that exists to keep the demonstration self-contained. Two changes come before production: swap that store for your own storage, and add the path validation it skips, so that anything outside `/memories` is rejected.

The loop differs by language. PHP wraps your handler closure in `BetaRunnableTool`, its generic tool wrapper. The Ruby and Go SDKs have no memory helper, so those examples run the tool-use loop themselves: they read Claude's `tool_use` block, perform the operation and return a `tool_result`.